A Mac fleet engineer at a design agency has checked his configuration profile three times and finds nothing wrong with it. Still, a few designers report that Claude Code exits with `Unable to read managed policy settings.` and this text on the `Detail:` line:

```text
plutil did not finish converting it
```

The profile may well be fine. It's a managed preferences profile, the macOS way of delivering an organization's managed settings to Claude Code. Before v2.1.321, that wording can mean Claude Code simply timed out while reading a valid profile.

The fix is to update those Macs to Claude Code v2.1.321 or later. Those versions name the cause, and after a timeout they read the profile a second time.